`session.thread_status_idle` with `stop_reason: budget_reached` opens a budget pause on a Claude Managed Agents event stream, arriving once for each thread as that thread pauses. It is an incomplete signal. When a thread's final request crosses the cap and also finishes the turn, that thread reports `end_turn`, while the session still reports `budget_reached`. Detection logic should therefore key on the session-level `stop_reason` and not on what individual threads say.